**Any preferred phrasing for the instructions inside a skill?**

Yes: imperative and verb-first. The create-cowork-plugin skill, which Anthropic publishes in the cowork-plugin-management plugin of its knowledge-work-plugins GitHub repository, recommends this style for the instructions in a plugin's skills. Its example is to write "Parse the config file" rather than "You should parse the config file". In practice, each instruction opens with the action and drops the "you should" lead-in. The style fits another recommendation in create-cowork-plugin, that the body of a skill be written as instructions for Claude to follow rather than as documentation for a user.